Documentation, allowed blocks, account currency and a checkout URL are the subjects suggested by four tool names in a Claude marketplace listing. In that order, the exact identifiers are `docs`, `wpcom-blocks-allowed`, `wpcom-change-account-currency` and `wpcom-checkout-url`. They sit beside tools for content and for domains in the WordPress plugin for Claude, which builds and manages WordPress sites through conversation.